Is a given Claude API resource reachable from the shell, and under what name? For users of `ant`, Anthropic's CLI for the Claude API, the quickest check happens without leaving the terminal, because running the tool with only its help flag yields a local list of resources.

```bash
ant --help
```

Once the name is known, fuller documentation is available elsewhere: no resource exposed by the CLI is missing from the Claude API reference, so anything that `ant --help` lists can be looked up there.